Whether a role may receive a particular OAuth scope when tokens are minted for a connector is expressed by the scope action `grant`. Access to a connector's tool is expressed differently, by one of two tool-access actions: `always_allow` or `use`. In the Anthropic Terraform provider (public beta), the `anthropic_beta_rbac_role_permissions` data source returns the first on a `connector_scope` grant and the second on a `connector_tool` grant.